When a gateway sends SSE `ping` events or `:` comment lines on a streaming response but no model output, Claude Desktop on third-party (3P) waits in two stages. The first stage lasts at least about five minutes. The second stage is a configurable number of additional seconds, 300 by default, taken from the gateway-only key `inferenceStreamIdleTimeoutSec` (since 1.44121.1). The Code tab has its own cutoff at 16 minutes of silence, which makes any setting over 900 no more effective on that tab.